An ID that begins with `mem_` in Claude Managed Agents (beta) points to one text document in persistent, cross-session storage. That document also has a `path`, which gives its location, and its size can't exceed 100KB. The limit applies per document, so 250KB of notes would have to be split over several. The document is called a memory, and the workspace-scoped container that holds it is called a memory store.